**Q: Can agents in the same Claude Managed Agents session read each other's conversation? And do they each need separate credentials?**

Conversation history is the part that stays separate. In a multiagent session on Claude Managed Agents (in beta, header `managed-agents-2026-04-01`), each agent works in its own session thread, which is an event stream with isolated context and a history that belongs to that agent.

The working environment is common to everyone. One sandbox, one filesystem and one set of vault credentials serve all the agents in the session, so the agents don't have separate credentials. When a lead agent delegates to a reviewer, the two have different histories, yet they operate on the same files with the same vault credentials.